**We use Claude through AWS. Do I still point at api.anthropic.com to list compliance review cases?**

No, Claude Platform on AWS has its own host. The List Review Cases endpoint, part of the beta compliance API, is at:

```
https://aws-external-anthropic.$AWS_REGION.api.aws/v1/compliance/review/cases
```

Your AWS region goes in the hostname, where `$AWS_REGION` stands. The path, `/v1/compliance/review/cases`, and the GET method match the direct Claude API, so the host is the only part of the URL that differs. Swapping the URL isn't the whole change, though: on Claude Platform on AWS the request is signed with AWS SigV4, and the same region value appears again in the signing string, `aws:amz:$AWS_REGION:aws-external-anthropic`.